A novelist finishes a brainstorming conversation with Claude and wants the results in her notes: a new page for a character, a line in today's journal entry, and a messy chapter outline put in order. Her notes are in Roam Research, an outliner-based, networked note-taking tool, and she would rather not retype anything.

Claude can do the writing through the Roam Research connector. It can create and edit pages, blocks and daily-note entries, add comments, and reorganize blocks. For encrypted graphs, the connector's listing on claude.com says that Claude can append or capture information to them. The novelist connects her graph, the body of notes that Claude should use, and chooses its access level. She then asks Claude to create the character page, add the daily-note entry and reorganize the blocks of the outline.